A repossession notice by itself is worth 1 point for financial distress in the desk_agent eval from anthropics/claude-cookbooks and does not fire a mandatory trigger, and the owner-give-up trigger needs a stolen vehicle that has since been recovered. From a desk file, the assistant can decide just two of the 5.2 triggers: a theft or fire loss that 9.5 finds a total loss with an ACV, the value worked out in that step, above $25,000, and the Watch List trigger. Step 9.9 of the fictional Acme Insurance manual lays down these limits.